A controller at a small software company is closing December and wants one checklist covering statement layouts, cash flow rules and last-minute entries. The financial-statements skill in the finance plugin of Anthropic's knowledge-work-plugins GitHub repository collects that material. Its workflow walks through income statement generation, and alongside it the skill keeps supporting references: cash flow statement presentation notes (ASC 230 / IAS 7), a balance sheet reference format, a cash flow reference format using the indirect method, eight common period-end adjustments and six reclassifications. She installs the plugin and runs the command:

```bash
claude plugin marketplace add anthropics/knowledge-work-plugins
claude plugin install finance@knowledge-work-plugins
```

```
/financial-statements monthly 2024-12
```

The skill says it does not provide financial advice, and that qualified financial professionals should review all statements before use in reporting or filings.